An engineer writing a C# desktop app for translating product manuals keeps a personal Claude API key exported in his shell. The app is meant to sign in with a saved team login, so his launch script clears the shell variables before every run.

The Anthropic C# SDK v13, for API version `2026-10-21`, lets him drop that script step. When code passes one credential (`ApiKey`, `AuthToken` or `ClientOptions.Credentials`), the client uses it and reads neither credential environment variables nor a profile on disk.

Asking for a profile by name follows the same principle:

```csharp
AnthropicCredentials.Resolve(profile: "name")
```

In v13 this call returns the credentials of the named profile even when `ANTHROPIC_API_KEY` or `ANTHROPIC_AUTH_TOKEN` is set. He substitutes the team profile's name for `"name"`, and the personal key in his shell no longer takes its place.